A backend developer, Mei, wants Claude in her team's Slack to have access to three more codebases. She submits an update with three new entries, and the whole request comes back refused. She needs to learn which entry the API could not match.

Her request went to the beta Claude Tag organization API, where the error code `repository_not_available` means that an added entry names nothing available to the organization. The HTTP status is 400. The response's `details` is a `BetaRepositoryNotAvailableErrorDetails` object:

```
error_code: "repository_not_available"
repositories: array of string
```

The `repositories` array lists each such entry exactly as it was sent and in the order it was sent. Because the strings are the ones she supplied, Mei can compare them directly with the entries in her request and find the ones at fault.